A small team runs a product-description generator for an online furniture shop on the Claude API. Looking through possible speedups, the lead developer spots several marked as adding no cost and plans to ship all of them tonight without testing, on the theory that free changes carry no risk.

In `/claude-api latency-optimize`, the claude-api skill's workflow for shortening the time per completed task, "adds no cost" is a statement about dollars. It says nothing about the answers. No change is free, safe or unable to change answers until an eval says so, an eval being the project's check of output quality.

A change that leaves the bill alone therefore gets the same treatment as one that raises it. The lead should run the shop's eval on each change, confirm that the descriptions hold their quality, and measure that the wait fell.